**Q: OAuth access tokens expire, so I guess I'll be signing in to Sentry again every time that happens with the Sentry autofix quickstart?**

You won't. Anthropic refreshes the Sentry token for you. In the Sentry autofix quickstart (anthropics/claude-quickstarts), webhook-started sessions use a credential stored in an Anthropic vault, and that credential holds both the access token and the refresh token for the Sentry MCP server.

Before a session connects, Anthropic checks the access token. If it has expired, Anthropic exchanges the refresh token at the token endpoint recorded in the credential. A new sign-in is needed only when that refresh fails.